A sales-call coaching tool caches its conversations with a single setting at the top of each Claude Messages API request. The developer copies that request to prime things before the first rep logs in, and the first real message stays slow.

The top-level `cache_control` field is automatic caching, which puts the cache breakpoint (the point up to which the prompt is stored) on the last block. In a cache pre-warming request, one sent with `max_tokens: 0` before users arrive, the last block is the placeholder user message, which real requests don't share. Pre-warming therefore needs an explicit breakpoint, meaning `cache_control` placed directly on a content block. The developer removes the top-level field from the pre-warm call and marks the system block:

```json
{
  "type": "text",
  "text": "You coach sales reps...",
  "cache_control": {"type": "ephemeral"}
}
```